**Gaps between a sample allowlist and a deployed Claude browser agent**

An attacker can pick the hostnames and URLs that appear in page content, so a real check has to parse addresses the way the browser would, never by splitting strings. Unintended schemes need refusing too, since the SDK ignores them. Redirects, form submissions, link clicks and requests a page issues itself are visible only to the driver, while some traffic escapes every URL check and calls for egress rules on the container. A sample host allowlist falls short of all this. You own that work for the URL policy of the browser toolset, in beta in the Python and TypeScript SDKs.